**Seeing MR !N in the Claude Code footer**

In a repository that has a GitLab remote, with an authenticated glab CLI, Claude Code can display a label of the form MR !N in its footer and statusline. The label carries a state of draft, pending or green. This indicator is the GitLab merge request badge, which Claude Code 2.1.234 introduced on August 17, 2026.